**Most of my support agent's prompt is lookup output that Claude already acted on many turns ago. Which context editing strategy suits that?**

Tool result clearing, with the strategy type `clear_tool_uses_20250919`. Among the Claude API's context editing strategies, it is the one best suited to agentic workflows with heavy tool use. The reasoning is that older results, such as search results or file contents, are no longer needed once Claude has processed them. It is a beta, so the header is required. These are the relevant arguments to `client.beta.messages.create` in the Python SDK, with all other options at their defaults:

```python
betas=["context-management-2025-06-27"],
context_management={"edits": [{"type": "clear_tool_uses_20250919"}]},
```

For general long-conversation management, server-side compaction remains the primary strategy for most use cases.